Silence from Anthropic after you upload findings on a Safety Case does not show that the upload was valid. Enterprise Frontier Safeguards (beta) gives no notification of an invalid answer, so checking against the validity rules falls to you. If you spot a mistake, overwrite the object, which is allowed until Anthropic has read a valid version. Once it has, that first valid version is counted and is final. Both behaviors apply to the Safety Case response file.